# Design note: SDK dependencies and region settings for a multi-language Bedrock deployment

**Context.** Services in several languages call Claude in Amazon Bedrock, the Messages API on the `bedrock-mantle` endpoint. Each build needs the right dependency, and each runtime needs an AWS region.

**Dependencies.** The client SDK supports Bedrock through a Bedrock-specific package or module, and the install step differs by language.

| Language | Install |
| --- | --- |
| Python | `pip install -U "anthropic[bedrock]"` |
| TypeScript | `npm install @anthropic-ai/bedrock-sdk` |
| C# | `dotnet add package Anthropic.Bedrock` |
| Go | `go get github.com/anthropics/anthropic-sdk-go/v2/bedrock` |
| Java (Gradle or Maven) | `com.anthropic:anthropic-java:3.27.0` and `com.anthropic:anthropic-java-bedrock:3.27.0` |
| PHP | `composer require anthropic-ai/sdk aws/aws-sdk-php` |
| Ruby | `bundle add anthropic` and `bundle add aws-sdk-core` |
| Rust | `cargo add anthropic --features bedrock` and `cargo add tokio --features macros,rt-multi-thread` |

Python, TypeScript, C#, and Go each name one item. Java, PHP, Ruby, and Rust each pull in two.

**Region.** A client receives its region as a creation argument or from the `AWS_REGION` environment variable. When neither is supplied, seven of the eight SDKs try `AWS_DEFAULT_REGION`. Java is the exception. The Java SDK consults the environment only when the code calls `BedrockMantleBackend.fromEnv()`. That method uses the default AWS Region provider chain, which also looks at the AWS config file and at EC2 instance metadata.

**Decision.** Deployments set `AWS_REGION` and do not depend on the `AWS_DEFAULT_REGION` fallback, since that fallback does not apply to Java. Java services build their backend with `BedrockMantleBackend.fromEnv()` so that the environment is read.